An administrator who revokes the organization's own encryption key should expect one category of record to remain readable afterward. These records sit under encryption that Anthropic manages, not under the customer-managed encryption key (CMEK), which is why revocation doesn't reach them. The category is called safety screening metadata: output derived from Anthropic's automated safety scans, such as match indicators and pattern identifiers, and not the conversations themselves.